If message threads (beta, server-kept conversations) fail to resume their turns, or tool runners ignore the resume limits that you configured in the Anthropic TypeScript SDK, check how auto-resume was registered. Both symptoms occur when the auto-resume middleware is wrapped inside another middleware. The correct setup lists it as its own entry in `middleware` when the client is constructed, here with a cap of three resumes:

```ts
import Anthropic, { betaAutoResumeMiddleware } from '@anthropic-ai/sdk';

const client = new Anthropic({
  middleware: [betaAutoResumeMiddleware({ maxResumes: 3 })],
});
```

The function that creates that entry is `betaAutoResumeMiddleware`.